Two dates are circled on the calendar at a company that makes a spare-parts search tool for machine shops. One is the later date that Anthropic gave it for a specific Claude model. The other, earlier, is when the team would like to use that model with zero data retention (ZDR). Its customers apply to Anthropic directly for ZDR.

The date from Anthropic is the deadline for separating that model's traffic into a ZDR workspace for approved customers and a 30-day-retention workspace for the rest. Using the model with ZDR before then requires accepting the Platform Zero Data Retention terms. The team should check what else it calls: if it also uses other models that those terms cover, it separates their traffic before accepting, because acceptance turns on ZDR for covered models in every workspace without 30-day retention.